A sermon and speech drafting tool uses a trick to look lively. It waits for Claude's complete draft, then reveals the text letter by letter with a fake typing animation. Nothing else happens during the wait, and the sidebar of the user's earlier drafts loads only afterward.

The animation can be replaced with streaming on the Claude API. Streaming lets the model begin sending its response before the full output is finished, and the application can process each part of that output as it arrives instead of holding off for the complete response.

Two changes follow for this tool. It can update the editor pane with every new piece of the draft, so the writer reads real output in real time. It can also perform other tasks in parallel, such as loading that sidebar while the speech is still being written.